**Q: My understanding is that Claude for Manufacturing recalculates setup cost for each quantity a customer asks about, instead of reusing one per-piece figure. Correct?**

Correct. The `quote-build` skill in the Claude for Manufacturing plugin tells Claude to re-amortize setup at every quantity break, meaning the setup cost is spread again over each quantity being quoted.

Setup is one of six elements in the skill's cost build-up: material, labor, machine, setup, outside processing and tooling. Margin is handled apart from those six. The skill's instruction is "Margin on its own line. Never buried," so the margin is not folded into the cost elements.